# How to check sign-in and membership settings with the Claude Compliance API

These steps show how people get into an organization, using the effective settings endpoint, which returns the state in force after all policies are applied.

1. **Request the settings.** Call `GET /v1/compliance/organizations/{organization_id}/settings` with the organization's UUID. The organization must be in the API key's hierarchy, or the call returns 404.

2. **Read the single sign-on (SSO) trio.** `sso_enabled` tells you whether SSO is on. Two further settings tell you whether it is required on every verified domain: `sso_claude_ai_enforced` ("Require SSO for Claude") covers Claude, and `sso_console_enforced` ("Require SSO for Console") covers the Claude Console.

3. **See what the identity provider drives.** When `sso_seat_tier_assignment_enabled` ("Assign seat tiers to IdP groups") is true, members receive their seat tier from their identity provider groups. `scim_welcome_email_enabled` ("Send a welcome email to new members") shows whether people added by directory sync (SCIM) get a welcome email.

4. **Check invitations and new organizations.** `member_invites_enabled` ("Member invites") shows whether members can invite people by email. `organization_creation_blocked` ("Restrict organization creation") shows whether anyone with an email address on a verified domain is prevented from creating organizations, personal accounts included. That second setting describes the whole parent organization, so only API keys not restricted to a single organization receive it, and it is true only while the parent organization has a verified domain.

5. **Note the session length.** The integer `account_session_duration_seconds` ("Shortened session length") is the number of seconds before members have to sign in again; null means no such limit is in force.

Limits that come from a member's role are not reflected in any of these values.